Switching between AES and RSA for a new Claude customer-managed encryption key (CMEK) in Azure Key Vault touches two flags and nothing else. AES uses `--kty oct-HSM --size 256` in a Premium vault, hardware-protected RSA uses `--kty RSA-HSM --size 3072` in a Premium vault, and software-protected RSA uses `--kty RSA --size 3072` in any vault. Azure portal users set Cloud Shell to Bash, and the lowercase Anthropic organization ID replaces `<ORGANIZATION_UUID>`. Here is the software-protected RSA form of `az keyvault key create`:

```bash
az keyvault key create \
  --vault-name <your-vault-name> \
  --name <your-key-name> \
  --kty RSA --size 3072 \
  --ops wrapKey unwrapKey \
  --tags anthropic-org-<ORGANIZATION_UUID>=true
```